**`"max_jwt_lifetime_seconds": 86400` and the leak trade-off**

`"max_jwt_lifetime_seconds": 86400` is the Anthropic federation issuer setting for a Microsoft Entra tenant where both managed identity workloads and Azure Kubernetes Service (AKS) Entra Workload Identity pods call the Claude API. It covers both paths, including managed identity tokens that carry up to 24 hours between `iat` and `exp`. The cost is that a leaked Entra token stays exchangeable for longer. A tight `oid` (managed identity object ID) match in the federation rule limits which identities can exchange a token, and disabling the rule is the response to a leak.